During a code review, Hana notices that a junior colleague's iOS branch opens the Zoom virtual agent's web page first and attaches the app's listeners afterwards. She wants to know which order the team should follow.

The iOS WKWebView lifecycle in the virtual-agent skill of the Zoom plugin for Claude is explicit. Step three reads "Register message handlers before navigation." Step four reads "Push/present webview controller with campaign URL." The listeners in the branch are those message handlers, so they belong in place before the webview navigates, and the controller is pushed or presented only afterwards.

Hana's review comment asks her colleague to move handler registration up, so that it follows the creation of `WKWebViewConfiguration` and `WKUserContentController` and the addition of user scripts, and precedes the code that shows the controller with the campaign URL.